**Q: What are the steps to get Deal Desk running locally?**

Provision once, then install and start the app. For Anthropic's Deal Desk workshop on Claude Managed Agents, copy the example env file, fill in `ANTHROPIC_API_KEY`, and run the setup script:

```bash
cp .env.example .env
# Fill in ANTHROPIC_API_KEY.
./bin/setup.sh
cd starter && bun install
```

`setup.sh` provisions the environment, the sub-agents, the coordinator agent (at v1, with no sub-agent roster yet), the memory store and the files. It then writes their IDs back into `.env` and copies that file into each app, so `starter/` and `solution/` share the resources. Run `bun dev` from `starter/` and open http://localhost:3000.